**Q: If the deck template has a box I have no data for, the pitch-deck skill just fills in a plausible estimate, doesn't it?**

A: No. The skill's content mapping reference, part of the Pitch Agent plugin in anthropics/financial-services, says not to fabricate data or make unsupported estimates. When a template requires more data than is available, it gives four options:

1. Flag the gap explicitly so the user can review it.
2. Mark that part of the template "Data not available" and explain why.
3. Search for additional sources, if appropriate.
4. Recommend adjusting the template if the data doesn't exist.